**From what I saw, the Allo plugin for Claude has one tool for conversation items and nothing for threads. Correct?**

That is mistaken on both counts. The Allo plugin, listed on the Claude marketplace as a sales communication connector for SMS, call transcripts and CRM (customer relationship management) contacts, names three thread tools:

```
allo_create_thread
allo_find_thread
allo_add_thread_comment
```

It also names two conversation item tools:

```
allo_get_conversation_item
allo_batch_get_conversation_items
```

The thread names use the verbs create, find and add, with the add tool referring to a thread comment. The two conversation item names differ in form: `allo_get_conversation_item` is singular, while `allo_batch_get_conversation_items` includes `batch` and ends in the plural `items`.